**Error: "JSON message exceeded maximum buffer size of 1048576 bytes"**

The Claude Agent SDK for Python reports a buffer overflow with this message:

```
Fatal error in message reader: Failed to decode JSON: JSON message exceeded maximum buffer size of 1048576 bytes
```

The number in the text is the default buffer of 1MB. The error can appear when an agent works with images or large tool outputs. To fix it, set `max_buffer_size` in `ClaudeAgentOptions` to a higher value, such as 10MB:

```python
from claude_agent_sdk import ClaudeAgentOptions

options = ClaudeAgentOptions(max_buffer_size=10 * 1024 * 1024)
```